# Decision guide: which input is missing from the morning report?

The daily-production-report skill, part of Anthropic's Claude for Manufacturing plugin, builds a morning production report from a consolidated dataset and can run on exports alone. Find the missing input in the left column to see what the skill directs Claude to do.

| What is missing | What the report does |
|---|---|
| Last night's export did not land | Reports the gap prominently and never silently reuses yesterday's data |
| One production line's export | Reports on the data that is there and names what is missing |
| The planning export | Reports actual output and says that plan comparison was unavailable, because output against plan cannot be computed |
| Standard cost | Reports scrap in units and says that it could not be priced |
| A downtime cost rate | Prices scrap only and states that downtime is unpriced |
| An earlier day, in either the history or the exports | Skips the week-over-week comparison |
| Limble, or any live CMMS connector | Loses the "maintenance work orders in progress" line, then fills it from the maintenance export where one exists, or omits it and says so |

A CMMS is a maintenance management system, and Limble is the skill's worked example of a CMMS connector. The skill rates the loss of that connector as minor.

Two rows come with a specific warning. For partial data, the rule is "Never let a section quietly shrink." For maintenance, the skill forbids a silently empty section, because a reader takes it to mean "no open maintenance" when the truth is "we could not see it."